A litigation manager juggles two files in one week. In the first, she has a stack of depositions and produced documents for a contract claim. In the second, she has older publications that might undermine a rival's patent. She asks whether one tool can compare legal requirements against such different material, and what it will hand back.

The `/claim-chart` skill in Anthropic's litigation-legal plugin (repository anthropics/claude-for-legal) maps elements against a target. The target can be an accused product, prior art, an evidence corpus, or a chart under review. Her depositions and documents form an evidence corpus, and her older publications are prior art.

The priority output depends on the mode. Civil mode (`--civil`) produces a gap list, and patent mode (`--patent`) produces a needs-evidence list. Each cell of the mapping is pin-cited to a specific place in the material.